In a garden-design planner, changing the model mid-chat triggers a scary dialog: "This modifies your conversation and may invalidate it." The developer added it after learning that altering earlier turns breaks Claude's replayed reasoning.

The warning confuses two things. Preserved thinking on the Claude API includes a prefix check, which verifies that the conversation before a replayed `thinking` block is unchanged. The request's `model` field is not part of that conversation record. Sending `claude-fable-5-1` where the last request sent `claude-opus-5` is therefore not an edit, and a model switch by itself never fails the prefix check.

The dialog's claim can go, with one caution kept. A separate model check decides whether the new model can read each earlier block. Claude Fable 5.1 reads Claude Opus 5's blocks, but in the reverse direction Claude Fable 5.1's blocks are left out of the request as of 2026-09-03.